Having a seller's data pulled together before the day's first meeting is the job of one Claude Cowork workflow that members of Anthropic's sales team count among those they use every week. Anthropic calls this workflow a daily briefing, or a daily prep stack. Viewers can see it in the webinar "How Anthropic's sales team run their week with Cowork," which is available on demand.